# Self-test: exact spellings for tracing with the Anthropic Ruby SDK

These exercises cover Ruby names and nesting that are easy to misremember when adding OpenTelemetry tracing to Claude API code. A span is OpenTelemetry's record of one operation. Try each item before reading its answer.

**Exercise 1.** A teammate wants to set the content mode, a tracing option of the client, and writes this line. What needs to change?

```ruby
Anthropic::Client.new(open_telemetry: {content_mode: "content"})
```

*Answer.* Two things differ from the correct form. The `content_mode` key sits inside a `traces:` hash, and its value is a symbol:

```ruby
Anthropic::Client.new(open_telemetry: {tracer_provider: OpenTelemetry.tracer_provider, traces: {content_mode: :content}})
```

**Exercise 2.** Write the configuration that prints every span to the console, and say when it runs.

*Answer.* Inside `OpenTelemetry::SDK.configure`, call `add_span_processor` on the `config` object. The processor is a `SimpleSpanProcessor`, and it wraps a `ConsoleSpanExporter`.

```ruby
OpenTelemetry::SDK.configure do |config|
  config.add_span_processor(
    OpenTelemetry::SDK::Trace::Export::SimpleSpanProcessor.new(
      OpenTelemetry::SDK::Trace::Export::ConsoleSpanExporter.new
    )
  )
end
```

The block registers the tracer provider, the object through which spans are created, so it has to run ahead of the first call that should be traced.

**Exercise 3.** Complete the method chain that sends session events from a client: `client.beta.sessions.events.____`

*Answer.* The missing name is `send_`, which makes the full call `client.beta.sessions.events.send_`. The final underscore is part of the method name in the Ruby SDK, and the chain begins at the client's `beta` namespace.